`dangerouslyAllowBrowser: true` switches on browser support in the Anthropic TypeScript SDK, which is disabled by default to avoid exposing API credentials.

```typescript
const client = new Anthropic({
  dangerouslyAllowBrowser: true
});
```

The option does not remove the risk. Any person who can open the webpage can copy the credential from its code and use it for anything that credential allows. For that reason, call the Claude API from your own back end rather than from browser code, and apply the same rule to internal tools.